**How to authenticate to the Zoom plugin's bundled MCP servers**

Authenticating to the Zoom MCP servers that ship with the Zoom plugin for Claude follows one expected model. The plugin, a partner-built entry in the anthropics/knowledge-work-plugins GitHub repository, bundles connectors to Zoom's hosted Model Context Protocol (MCP) servers, and its zoom-mcp skill says which auth model to plan for. That model is user OAuth, which the skill also calls "the primary documented path."